**`Anthropic-Worker-ID`: unique across workers, constant across polls**

`Anthropic-Worker-ID` is the header that a custom worker sends when it polls for work from a Claude Managed Agents (beta) self-hosted environment on Claude Models on Google Cloud (Anthropic managed). Two rules govern its value: no other worker may use the same ID, and a given worker repeats its ID on each poll. The header matters for the connection check, because the `workers_polling` stat counts only workers that include it.